"AI roles as Delegation outcomes" is Lesson 7 of the Claude Academy course "AI Fluency for Creative Work". The lesson names the five shapes that a Delegation decision tends to take, and it treats each shape as a role that AI occupies in a creative practice. The five outcomes are No AI, Consultant, Tool Builder, Co-Creator and Medium. No AI is counted as an outcome in its own right, alongside the other four.